# How to read the fallback credit outcome in a streamed retry

A streaming client on the Claude API needs to learn whether a retry earned its fallback credit, the beta feature that spares a refused conversation from being cached at your expense twice when it moves to another model. The answer is in `usage.fallback_credit`, an object that the `fallback-credit-2026-07-01` beta provides. The betas `fallback-credit-2026-06-01`, `server-side-fallback-2026-07-01` and `server-side-fallback-2026-06-01` return tokens on refusals but no outcome.

1. **Look in two events.** The stream carries the object in `message_start`, then repeats it in the final `message_delta`.

2. **Attach it to that one response.** The object says nothing about earlier or later retries, so three attempts with one token have three separate outcomes.

3. **Resend on `temporarily_unavailable`.** The API couldn't check the token. Sending the identical request again within 5 minutes of the refusal can still redeem it. The redemption mode determines how an outage looks: `best_effort` serves the retry at the normal price when redemption is unavailable, and `strict` answers with a 529 error.

4. **Change the model on `invalid_target_model`.** The retry went to a model that isn't a permitted fallback for this particular refusal. Pick a permitted one and send again before the token's 5 minutes end.

5. **Stop on `expired`.** Either the 5 minutes are over or a single-use token can't be used. No further request will redeem it.

6. **Record `reprice_unavailable` and `not_enabled`, then move on.** Both mean that the request was served without a credit and that nothing in it needs changing. They can appear in `strict` as well as `best_effort`, so a client that uses only `strict` should still expect them.